DEL, C1 control and Unicode format characters that occur inside strings of Claude Code's JSON output appear as `\uXXXX` escapes from version 2.1.311 onward. A program that parses the output receives the same values as before. Two output formats are covered by this change in Claude Code: `--output-format json` and `stream-json`.